**`LegacyEnumSchema`**

`LegacyEnumSchema` keeps the older enum form in the meta-schema proposed by SEP-1330, a Model Context Protocol (MCP) proposal created 2025-08-11. It requires `enum`, an array of strings, and `type`, fixed to `"string"`. Optional properties are `title`, `description` and `enumNames`, the non-standard array of strings that supplies display names.

```json
"enumNames": {
  "type": "array",
  "items": { "type": "string" }
}
```

The four new definitions (untitled and titled, single-select and multi-select) all set `additionalProperties: false`, but `LegacyEnumSchema` does not. SEP-1330 is a historical record, and the current MCP specification is authoritative.